**Two sessions on one fleet of machines: whose job is the boundary?**

Imagine several sessions of a Claude Managed Agents (beta) agent executing commands on hosts your team runs. Anthropic does not separate those sessions for you, and it does not limit which outbound connections the hosts allow. Both tasks fall to your team, because you operate the machines on which the worker executes the agent's tool calls. Isolating sessions from each other and controlling network egress come with the role of operator of a self-hosted sandbox.